**Connecting sources for an ongoing job in Claude Tag**

Connections in Claude Tag show Claude a team's tools and the information at hand. For an ongoing job, connect what Claude needs to read: the tracker, the channels where the work happens, and the docs where decisions land. Afterward, confirm Claude's access by asking it:

```
what can you access from here?
```